A service meant to call Claude Platform on AWS (Anthropic-operated, with AWS IAM access control) using its instance's credentials may end up signing with other ones if a higher-ranked source holds credentials. The client follows the standard precedence chain: constructor arguments, then AWS credential environment variables such as `AWS_ACCESS_KEY_ID`, then the shared profile. It reaches the last entry, an assumed role or instance metadata, only after those three.